**Q: When does the ad-manager skill cut a budget, and when does it leave one alone?**

The Change Playbook of the ad-manager skill, in Anthropic's small-business plugin, gives two triggers for a decrease. One is a cost per result that is 40%+ worse than the trailing average. The other is frequency above 4 combined with falling CTR (click-through rate). A budget should be left alone when the campaign is under the minimum volumes set out in the skill's `diagnostics.md` file. Leaving things as they are is the expected outcome much of the time: the playbook says, "Most weeks, the right answer is no change." Any decrease, like every other change, needs the owner's fresh yes before it is made.